To keep requests small, a car-rental help chat drops the oldest message whenever the conversation passes twenty entries. Most turns work, but some fail as bad requests with no obvious pattern.

The trimming is the cause. In a Claude API request, the `messages` array must begin with a message whose role is `user`. When the trimmer removes the customer's opening question, Claude's reply moves into first position, and a request whose first message has the role `assistant` is rejected with a 400 (`invalid_request_error`).

Retrying does not help, because a 400 is not a retryable error. The developer should make sure that whatever logic builds the array leaves a `user` message at the front, and check this before sending. The array also cannot be empty, since an empty `messages` array produces a 400 too.